**Q: We just set our repo to On for PR Steward. What triggers it, and will it notice PRs that were already open?**

In a GitHub repository where PR Steward is set to **On**, four events start it:

- You open a pull request.
- You reopen a pull request.
- You mark a draft as ready for review.
- A push lands on an open pull request that PR Steward hasn't started on before.

The last trigger covers your existing pull requests: PR Steward starts on them at their next push. Exceptions apply. It skips drafts, pull requests from forks, and those opened by someone without write access, and on a bot's pull request it starts automatically only after a check fails. PR Steward is in public beta on Claude Team and Enterprise plans.